dv-reporting is a skill in the DoubleVerify plugin, a Beta listing in the Claude marketplace. Its description calls it "the required entry point for all DV Pinnacle data access on this surface," where DV stands for DoubleVerify. The skill's instructions state that it must be loaded before any DV MCP tool is called, and that if DV MCP tools are present in the session, dv-reporting is to be loaded first.